Gareth, a desktop support engineer, is testing a laptop handover and sees two oddities. Outlook closed partway through a sign-out cleanup on one machine. On another, a new employee opened Claude with her own account and was never asked about the previous person's data.

Both match how Claude for M365 deletes Claude for Outlook data at a sign-out or account switch. A deletion that is interrupted is tried again when a task pane next opens, up to five times. On the first laptop, Gareth opens the pane to trigger another attempt.

For the second laptop, the version history matters. An account switch is noticed only if the previous account was signed in on a version of the add-in that has this deletion behavior. If the earlier employee only used a version without it, the switch goes unnoticed.